**My Python agent on the Claude Messages API dies mid-run when the API is briefly overloaded. Aren't the SDK's built-in retries enough?**

The default may be too small for an async-tools loop. With async tools, your application answers a slow tool call with a `tool_result` whose `status` is `"running"` and delivers the outcome later, so work can be in progress for minutes. The Anthropic Python SDK retries 2 times by default, and a short overload can use those up and end the loop while a call is still running. Raise the count when you create the client:

```python
import anthropic

client = anthropic.Anthropic(max_retries=10)
```

Ten retries usually take under a minute, or longer if the API says how long to wait.